**Have a file ID from a Skill-generated spreadsheet. Python SDK call to fetch it?**

Use the Files API: `client.files.download(file_id=file_id)` fetches the file, and `write_to_file` on the returned object saves it. Wrap both in a check that your code found an ID in the Claude Messages API response:

```python
import tempfile
from pathlib import Path

if file_id:
    output_path = Path(tempfile.gettempdir()) / "quarterly_sales.xlsx"
    file_content = client.files.download(file_id=file_id)
    file_content.write_to_file(output_path)
    print(f"Saved to {output_path}")
```

This version writes to the system temp directory. The download is needed because an Agent Skill saves its output in the code execution container, and the response hands you a reference to that file. The ID comes from `output.file_id` on a `bash_code_execution_output` item inside the `bash_code_execution_tool_result` block.